**Customer-managed keys and recurring 503s in the Safety Cases API**

A workspace's customer-managed key (CMEK), if it has one, is the thing to check when a message read keeps returning a 503 error. Message reads are requests to read a flagged message. If the read still doesn't work after that check, investigate the message another way. On Claude Platform on AWS, the 503 can also keep appearing for a message that you sent before the workspace started using its safety data bucket.